**Retrying, quoting and managing queued messages in VS Code**

A reply lost to overload, a server error or a dropped connection can be retried with Try again. A message waiting in the queue can be handled with Edit, Remove or Send now. Selecting part of a reply offers Quote and Side question as buttons, in the right-click menu and in the Command Palette. Mermaid diagrams in replies come with Show source. Claude Code 2.1.334 added all of these on December 1, 2026, to the VS Code extension's new look, whose command menu also gained "Turn off new look…".